**Questions about a Zoom OAuth callback**

These answers reflect the OAuth guidance on the `state` parameter in the Zoom plugin for Claude, found in anthropics/knowledge-work-plugins. CSRF stands for Cross-Site Request Forgery.

*What arrives at the callback?* After the user authorizes, Zoom redirects to the app's callback URL with two values in the query string, the authorization code and the state that the app sent earlier, as in `/callback?code=xyz&state=abc123`. The app fetches the state saved in the session and checks that the two are equal before it exchanges the code for a token.

*Why not simply exchange whatever code shows up?* The plugin lists that as a common mistake: a callback that reads only `code` and exchanges it with no state check is wrong. In the attack it describes, the attacker begins an OAuth flow, obtains an authorization code in the callback, and lures the victim to the callback URL carrying that code. When the victim's app exchanges it, the attacker's Zoom account is linked to the victim's app account and the attacker gains access to the victim's app data.

*What should happen on a mismatch?* The plugin's implementation example reads `code` and `state` from `req.query`, compares `state` with `req.session.oauthState`, and returns HTTP 403 with the message "Invalid state parameter - possible CSRF attack" when they differ. Its shorter corrected handler does the same ahead of the exchange:

```javascript
if (state !== req.session.oauthState) {
  return res.status(403).send('CSRF detected');
}
```

In both versions, the code is exchanged for tokens only when the values match.